The developer of a podcast research assistant has been uploading transcripts for Claude over several months and wants a complete inventory with names and sizes. She has started sketching a loop that fetches one batch of results after another. That loop is unnecessary. The Claude Files API, which stores uploads for use in Messages API requests, has a list operation, and the Anthropic Python SDK auto-paginates it: iterating the result directly walks across all pages for you.

```python
import anthropic

client = anthropic.Anthropic()

for f in client.files.list():
    print(f.id, f.filename, f.size_bytes)
```

Each item gives the file's `id`, its `filename` and its size in `size_bytes`. Listing is free, like uploading and deleting. The Files API is out of beta, so `client.files` needs no beta header, though it does require SDK 0.124.0 or later. It is unavailable on Amazon Bedrock and Google Vertex AI.